**The `skills` option**

The `skills` option on `query()` in the Claude Agent SDK controls which Agent Skills Claude can invoke in the main conversation. It accepts three kinds of value: `"all"` lets Claude invoke every skill the SDK discovered, a list of skill names limits Claude to those skills, and an empty list, `[]`, lets Claude invoke none of them.

```python
options = ClaudeAgentOptions(skills="all")
```